Where does the word "echo" in the test address come from? A developer trying out a private connection between Claude and a bakery wholesaler's ordering tools sees it in the URL, while the test container is called `hello-mcp`.

The answer is in the proxy config for MCP tunnels on Claude Platform (research preview, access by request). The quickstart writes `config/mcp-proxy.yaml` on macOS or Linux like this, with `TUNNEL_DOMAIN` holding the tunnel's domain:

```bash
cat > config/mcp-proxy.yaml <<EOF
listen_addr: ":8080"
tunnel_domain: ${TUNNEL_DOMAIN}
tls:
  cert_file: /data/tls.crt
  key_file: /data/tls.key
routes:
  echo: http://hello-mcp:9000
EOF
```

The file sets the listening address, the tunnel domain, the paths of the TLS certificate and key, and a `routes` map. The entry `echo: http://hello-mcp:9000` points the name `echo` at the sample MCP server on port 9000, which Claude reaches at `https://echo.<your-tunnel-domain>/mcp`.